**Catching bad IDs before the request: two Python guards for the Compliance API**

Some 400 `invalid_request_error` responses from Claude Platform's Compliance API can be prevented in client code. These plain Python helpers make no network calls.

```python
GENERATED = "/v1/compliance/apps/chats/generated-files/"
FILES = "/v1/compliance/apps/chats/files/"

def read_prefix(found_in: str) -> str:
    # found_in: "generated_files", "files" or "project"
    return GENERATED if found_in == "generated_files" else FILES

def check_delete(file_id: str) -> None:
    if file_id.startswith("claude_gen_file_"):
        raise ValueError("cannot be deleted on its own")

def check_project_filter(params: dict) -> None:
    if not params.get("project_ids[]"):
        return
    if len(params.get("organization_ids[]", [])) != 1:
        raise ValueError("need exactly one organization_ids[] value")
    if params.get("user_ids[]"):
        raise ValueError("user_ids[] cannot be combined with project_ids[]")
```

`read_prefix` routes by where an ID was found. A chat message's `generated_files` array contains both `claude_file_...` and `claude_gen_file_...` IDs. The generated-file endpoints serve content and metadata for both, whereas the file endpoints accept only the `claude_file_...` form of the two. IDs from the `files` array and project file IDs, including `claude_proj_file_...`, go to the file endpoints.

`check_delete` stops an operation that the API does not provide: removing a `claude_gen_file_...` file by itself. Passing this check does not describe how to delete other files, which have their own steps.

`check_project_filter` covers `GET /v1/compliance/apps/sessions/remote`, the list of sessions that run in the cloud. It enforces two of that endpoint's rules for `project_ids[]`. A third rule remains for the server to enforce: every value must be a valid ID of a project in the new projects experience, and a classic project's ID is refused.